Which backends belong in the test matrix? The maintainer of an esports tournament bot lets organizers plug in their own Claude access, and a new option clears old bracket lookups from long match-day conversations. He needs to know where that option can run.

The option is built on context editing, which has the API clear selected content from conversation history. Seven platforms offer it, each in beta, through the Messages API, for all models:

1. Claude API
2. Amazon Bedrock
3. Amazon Bedrock (bedrock-runtime)
4. Claude Platform on AWS
5. Claude Models on Google Cloud (Anthropic managed)
6. Claude Models on Google Cloud (Google managed)
7. Microsoft Foundry

The matrix therefore gets seven rows, with the two Bedrock entries and the two Google Cloud entries listed separately. The feature's required beta header is `context-management-2025-06-27`.